Six subagent requests leave an application simultaneously, all carrying the same long instructions, and the developer expects five of them to reuse what the first one cached. The Claude API does not work that way: requests sent at the same moment get no such reuse from one another. The limit belongs to prompt caching, and it applies to concurrent subagents (separate requests for independent subtasks) as it does to any other simultaneous requests.